Sofia, a data analyst learning to build assistants, noticed something puzzling while testing the example MCP (Model Context Protocol) client from the Claude Academy course "Claude with Amazon Bedrock". She chose "/format" and picked a document, and Claude returned the whole thing rewritten in Markdown, even though she never pasted the document's text.

The sequence in the course's example client explains it. The client takes the "format" prompt with the document ID interpolated and feeds it directly to Claude as a user message. Claude therefore receives both the instructions and the document ID. Claude then uses the available tools to fetch the document's content, and it responds with the reformatted result. What the prompt carried was the ID, and the content came through a tool call.